**Q: I've been asked to host Agent Battle and I'm not an infrastructure person. I assume I'll need an engineer with SSH access standing by all day?**

No. According to `HOST.md`, the presenter runbook for Agent Battle (the Minecraft workshop on Claude Managed Agents in Anthropic's `cwc-workshops` repository), a host needs exactly one thing: the event server, deployed somewhere with a stable public URL. Once that exists, the running of the event happens in a web admin panel. From there you open the scoring window, reset the board and watch who is connected, with no shell, no SSH and no on-call engineer. The runbook adds that you don't need the person who deployed the event server either, unless the hosting account itself needs attention.